**`/claude-api` in the Linear × Claude Managed Agents quickstart**

`/claude-api` is the skill that the CLAUDE.md project file of the Linear × Claude Managed Agents quickstart tells Claude to invoke first when a user asks to set up the bridge, get it working or debug it. The skill loads the full Managed Agents API reference: agents, sessions, environments, events, webhooks, outcomes, multiagent, vaults and memory stores. CLAUDE.md directs Claude to treat it as the source of truth for any SDK call it writes or edits, and adds: "Don't guess field names." Exact shapes come from the skill's `shared/managed-agents-*.md` docs.